**Arriving at the detail page is not the finish line**

Landing on a new MCP tunnel's detail page in the Claude Console means provisioning is done, while connectivity still waits on a registered CA certificate and on your stack dialing in with the tunnel token. The path there starts at `platform.claude.com/workspaces/default/resources/mcp-tunnels`: pick a workspace, click **New tunnel**, type the mandatory name, optionally enable **Set up programmatic access**, and finish with **Create tunnel**. The feature is in research preview on Claude Platform.